Between patient visits, a physician investigator is drafting a study plan. He wants to see how far along it is and what happens if something breaks partway.

The clinical-trial-protocol skill in Anthropic's anthropics/healthcare GitHub repository covers both in its full workflow of six steps. It tells Claude to check the saved metadata before each step and to skip any step already marked complete, showing "✓ Step [X] already complete". Claude is also to display "Progress: [X/6] steps complete" along with an estimated remaining time.

If a step fails, the skill instructs Claude to ask the user whether to retry or exit, and to save the current state so that the workflow can resume. The investigator can therefore exit after an error, restart the skill later and continue from the next incomplete step.